**My short prompts never seem to hit the cache on Claude Haiku 4.5. Is prompt caching broken?**

Probably not. Each Claude model has a minimum cacheable prompt length, and a prompt below it isn't cached. For Claude Haiku 4.5 that minimum is 4,096 tokens. For Claude Haiku 5.5 it is 512 tokens, so much shorter prompts qualify.

The gap shows up in agent workloads. Anthropic ran an internal set of 79 scripted tasks as Claude Managed Agents sessions, and Claude Haiku 4.5 did not cache 80% of its requests. Every one of those uncached requests had a prompt of about 4,100 tokens or fewer. Check your prompt sizes against the 4,096-token minimum before looking for a bug.